**Q: I noticed Anthropic ran an extra "Extended" day of Code with Claude in San Francisco. My guess is the main event got far more interest than it could fit. Is that why?**

Yes, that is the reason Anthropic gave. It said that demand to attend Code with Claude in person "far exceeded our expectations." To give more people access to the event experience, Anthropic added a second day, Code with Claude: Extended San Francisco, on May 7, 2026. That added day had a narrower audience, since it was just for independent developers and early-stage founders.